**Q: Do my end users have to belong to a Claude organization before they can log in to my app with Claude? That would rule out a lot of individuals.**

Not for a basic sign-in. When a Sign in with Claude request (the feature is in beta) asks only for the account identifier, email address and name, the user doesn't need a Claude organization.

There is one exception: if your app is limited to your own organization, that exemption doesn't apply. Note also that the rule is stated for requests restricted to those identity details. For an app that isn't organization-limited and wants just identifier, email and name, individuals without an organization can sign in.